Exactly 20 plugin collections appear in Dmitri's export, though his media company has far more. He administers its Claude Enterprise organization and suspects a bug.

The Claude API's List Plugin Marketplaces endpoint returns results in pages, with 20 items each by default. Every response has a `next_page` field holding a token or null. To get the following page, Dmitri copies the token into the `page` query parameter of the next request:

```bash
curl "https://api.anthropic.com/v1/organizations/plugin_marketplaces?page=page_MjAyNi0wOS0xNlQxNDowNTowOVo" \
    -H 'anthropic-version: 2026-10-21' \
    -H "Authorization: Bearer $ANTHROPIC_API_KEY"
```

He repeats this with each token he receives. Raising `limit`, which ranges from `1` to `1000`, cuts the number of calls. The rate limit of 300 requests per minute is shared by all Plugins API `GET` and validation requests. The Plugins API is for Claude Enterprise only, not Claude Platform (Claude Console) organizations or those with HIPAA readiness enabled.